# How much Claude Opus 5.6 can read, write and already knows

Three boundaries shape any task given to Claude Opus 5.6.

## What fits in

The context window is 1M tokens. How much text that represents depends on the tokenizer, the component that splits text into tokens. On the current tokenizer, introduced with Claude Opus 4.7, 1M tokens comes to about 555k words or 2.5M Unicode characters. Models that predate it pack roughly 750k words into the same 1M tokens. Another common rule of thumb puts 200k tokens at roughly 150k words. A 400k-word collection therefore takes up a little over 70% of the Opus 5.6 window.

## What comes out

On the synchronous Messages API, Claude Opus 5.6 writes at most 128K tokens. A higher ceiling of 300k output tokens exists in beta on the Message Batches API through the `output-300k-2026-03-24` header, and it applies to these models:

- Claude Opus 5.5, Opus 5, Opus 4.8, Opus 4.7 and Opus 4.6
- Claude Sonnet 5.5, Sonnet 5 and Sonnet 4.6
- Claude Haiku 5.5

Claude Opus 5.6 is absent from that group.

## What the model brings

The reliable knowledge cutoff marks the date through which a model's knowledge is most extensive and reliable. For Claude Opus 5.6 it is October 2026, and the training data cutoff falls in the same month. A task about later events, such as a library version published in December 2026, is better served by placing the material in the prompt, where it counts against the 1M-token window.